**Error: this write left the memory index over its read limit**

This Claude Code error follows a write by Claude that leaves `MEMORY.md`, the auto memory index, beyond its read limit of 200 lines or 25KB. The write itself goes through. The message reports the overage, warns that entries at the end are already invisible to readers, and tells Claude to cut the file to under 140 lines:

```text
Error: this write left the memory index at MEMORY.md at 214 lines, over its 200-line read limit. The write succeeded, but everything past the limit is silently dropped each time the index is loaded — entries at the end are already invisible to readers. Rewrite it to under 140 lines now: keep one line per entry, move detail into topic files, and merge or drop stale entries.
```